**Q: I'm new to this. How can I check that my MCP server's no-login tools really work without a token before I hook it up to Claude?**

Use `curl` against your own server. On a server with lazy authentication, where only protected tools require sign-in, send a `tools/call` request for a public tool with no `Authorization` header. The `-i` flag makes the status line print:

```bash
curl -si http://localhost:3000/mcp \
  -H 'Content-Type: application/json' \
  -H 'Accept: application/json, text/event-stream' \
  -d '{"jsonrpc":"2.0","id":1,"method":"tools/call","params":{"name":"list_products","arguments":{}}}'
```

Substitute your own server URL and public tool name for `http://localhost:3000/mcp` and `list_products`. A correct server answers `200 OK` with the JSON-RPC tool result, and the response has no `WWW-Authenticate` header.